The bookkeeper at a construction company emails the Owner every month asking for screenshots of Claude's billing page. The Owner is tired of forwarding them but doesn't want to make the bookkeeper an Owner.

On the Claude Enterprise plan, a custom role can carry admin permissions, which open specific administrative areas such as billing. While creating or editing the role in Organization settings > Roles, the Owner sets each admin setting on the Permissions tab to No access, Can view, or Can manage. No access hides the area from the member's organization settings. Can view shows the same pages with controls disabled or read-only. Analytics is an exception: it has no Can manage level, and its Can view isn't read-only.

For the bookkeeper, the Owner picks Can view for billing and No access elsewhere. Admin permissions apply only to members whose role is set to "Custom."